**Picking a screenshot size for a 2560x1440 desktop that Claude will control. Would a square 1024x1024 image do?**

Choose a size with the display's aspect ratio instead. For a 2560x1440 display, 1280x720 matches, while a square image doesn't. A driver for the computer toolset in the Python or TypeScript SDK (beta) should settle on one size for its full screenshots and keep it unchanged for the whole session.

Every point Claude sends is a pixel position in those screenshots, and your driver converts between screenshot and display pixels itself. A pair of constants works well for that:

```python
SCREENSHOT_SIZE = (1280, 720)  # the size of every full screenshot the driver returns
DISPLAY_SIZE = (2560, 1440)
```

The chosen size also has to fit the model's image limits, since the SDK never resizes an image.